Highlighting a cited passage in your interface requires knowing which unit the location uses. Expect pages counted from 1 when the evidence is in a PDF, characters counted from 0 when it is in plain text, and positions counted from 0 in your original content list when it is in a custom content document. Each location is a range with an exclusive end. The Claude API's citations feature picks among these formats according to the cited document's type.